"Unmatched performance for production coding tasks" was Anthropic's claim, made on a webinar page, about Claude Opus 4.1 and the then-new 1M context window for Sonnet. The wording is Anthropic's own description of one learning topic. The on-demand webinar that takes up this topic is "Building for production ready use-cases: How Lovable scales with Claude", presented jointly with the app development platform Lovable.